**MCP and LSP servers declared by a Claude Code plugin**

MCP servers and LSP servers are two kinds of server that a Claude Code plugin can declare. For an enabled plugin, Claude Code connects to the declared MCP servers and gives Claude their tools. A stdio MCP server runs as a process that Claude Code starts on your machine. Claude Code also starts the plugin's LSP servers, which are language servers. Both kinds run outside the Claude Code sandbox. The plugin's `.mcp.json` file shows each MCP server's command or URL.